**Do beta names change when I move from the Claude API to a cloud platform?**

*We're porting to Microsoft Foundry and Google Cloud. I assumed each cloud has its own names for Claude betas. Where's the mapping table?*

You don't need one. A Claude beta has the same name on every platform that accepts it. What varies is availability, since not every platform accepts every beta, and the way the name is sent.

Claude Platform on AWS, Microsoft Foundry, Google Cloud and Claude in Amazon Bedrock (the `bedrock-mantle` endpoints) all take the name in the `anthropic-beta` header, just as the Claude API does:

```http
anthropic-beta: thinking-binding-controls-2026-08-01
```

Amazon Bedrock's InvokeModel API is different: it reads beta names from the request body. Before porting, confirm that your target platform accepts each beta you depend on.